Contacting your Anthropic account team, revoking no certificate, and still reviewing every token: an Owner takes this path during a Claude Enterprise MCP tunnel leak check only under narrow conditions. The team lacks a recorded fingerprint for an old or new certificate authority (CA), a proxy that is running might still serve it, and a recognized case applies, for example a lost CA, an incomplete or failed replacement, or going back to the old CA. With all three met, the unrecorded CA accounts for a single certificate.